**Q: What should I log to catch Claude API message threads quietly not working?**

Log request bytes for every call. A message thread lets calls after a conversation's first send only their new messages, so those requests should be small. Count the large requests that come after the first one, and report that count beside every timing. You need it because an SDK helper may resend the whole conversation or drop the thread without raising an error, and a timing alone won't show that.

Bytes also give you a setup check. Before measuring anything, look at the size of a conversation's second request to confirm that the API accepted `thread`.